Both the web server and the nightly report job of a solar-installer proposal tool contain their own code for renewing an installer's Claude credentials. Occasionally both fire for the same installer, and one of them sends a token that the other already spent.

That design is risky under Linked billing (Claude Platform OAuth, in beta), where each customer has OAuth tokens that bill only that customer. A refresh token sent again more than 30 seconds after first use ends the connection. The fix has three parts:

1. Move all refreshes into one service, which runs one refresh at a time for each customer.
2. If that service has replicas, give them a shared lock. Take it before reading the installer's stored tokens and release it only once the new ones are stored.
3. Save the new refresh token first, and use the new access token afterward.